**The `expect` key of Claude Code plugin eval mock files**

`expect` is an optional frontmatter key, unset by default, in a mock file that answers an MCP tool during `claude plugin eval` (Claude Code v2.1.269 or later). It is a map whose keys are dotted input paths. Each value is a type name such as `string`, `number`, `boolean`, `array` or `object`, a `/regex/`, a literal, or a list of allowed literals. When a call violates the map, the run aborts with score 0 and is reported as `aborted`, together with the server, the tool and the reason.

```markdown
---
expect:
  issue.title: string
  issue.priority: [low, high]
---
Issue created.
```